`disableWslSessions` is a Claude Desktop app-behavior key that matters when an administrator creates Claude Code's `managed-settings.json` on a Windows device where users run Windows Subsystem for Linux (WSL) sessions. The new file, which holds Claude Code's administrator policy, blocks those sessions. Setting `disableWslSessions` to `false` in machine policy (`HKLM`) allows them. The Windows file doesn't apply inside WSL by default, so a key added to it for Claude Desktop on third-party (3P) has no effect on the WSL sessions that are allowed.